**Our billing host serves a lot of endpoints, but Claude only needs invoices. Can a Claude Tag credential cover just part of a host?**

It can. When you add the credential to a bundle through the Claude Tag API, which is in beta for Claude Enterprise organizations, send `path_prefixes` along with `allowed_hosts`. The credential is then limited to those paths. This request body limits a token to `/v1/invoices/`:

```json
{
  "display_name": "Billing API",
  "allowed_hosts": ["billing.example.com"],
  "path_prefixes": ["/v1/invoices/"],
  "auth": {
    "type": "bearer",
    "headers": [
      {"name": "Authorization", "value": "Bearer $BILLING_API_KEY"}
    ]
  }
}
```

Sent in a shell heredoc, `$BILLING_API_KEY` expands to your token. Anyone who can work with Claude where the bundle applies can still have Claude use the credential, so keep the secret's own access narrow too.